**Questions a reviewing attorney might ask about `/oc-status`**

`/oc-status` is the skill in the litigation-legal plugin of Anthropic's claude-for-legal repository that drafts status emails to outside counsel and writes a summary of each run.

**What am I asked to check in a draft?**
Each markdown draft ends with a note called the send gate, which marks the email as a draft for attorney review. It lists four checks: "privileged content you did not intend to share outside the engagement circle, factual accuracy, tone, and budget posture."

**These are routine check-ins. Can they go out without review?**
The send gate says no. Its instruction is "Do not send unreviewed," and its reason is that even a routine weekly message can surface theory, strategy, or concessions that the sender never meant to put in writing.

**One draft has no bulleted items. Is something missing?**
Not necessarily. The skill matches the house tone recorded in the plugin's `CLAUDE.md` and imposes no minimum template. Where the recorded style is "one line, first name, done," the bulleted structure is dropped.

**How would I learn that a serious matter has no outside firm?**
The Anomalies section of the run summary lists matters without outside counsel assigned and flags any that are high or critical risk.

**What if a firm is assigned but there is no address to write to?**
The same Anomalies section has a second list for matters that have outside counsel but no email address in the log.